# Three Configuration Profiles for a Zoom RTMS Bot, Compared

The partner-built Zoom plugin for Claude (anthropics/knowledge-work-plugins) has an example bot for RTMS, Zoom's Real-Time Media Streams, which reads meeting media over WebSockets. The example offers three sets of environment variables: an aggressive one for a high-priority production bot, a conservative one for cost-sensitive batch processing, and a fail-fast one for development and testing.

| Variable | Aggressive | Conservative | Fail-fast | Recommended range |
|---|---|---|---|---|
| `RTMS_CONNECTION_MAX_ATTEMPTS` | 10 | 3 | 2 | 3-10 |
| `RTMS_CONNECTION_RETRY_DELAY_MS` | 3000 | 10000 | 2000 | 2s-15s |
| `RTMS_RECONNECT_MAX_ATTEMPTS` | 5 | 2 | 1 | 2-5 |
| `RTMS_RECONNECT_BASE_DELAY_MS` | 1000 | 5000 | 1000 | 1s-5s |
| `RTMS_KEEPALIVE_INTERVAL_MS` | 3000 | 15000 | not set | 3s-30s |
| `RTMS_WEBHOOK_WAIT_TIMEOUT_MS` | not set | not set | 60000 | none listed |

The aggressive profile takes the top of both attempt ranges, with 10 initial connection attempts and 5 mid-stream reconnections. Its keep-alive ping interval of 3000 ms is the minimum, which the example says comes from Zoom's docs; the default for `keepalive_interval_ms` is 5000.

The conservative profile takes the bottom of both attempt ranges, 3 and 2, and waits longer throughout: 10 seconds between connection attempts, a 5-second reconnect base delay and a ping every 15 seconds.

With 2 connection attempts and 1 reconnection, the fail-fast profile falls below the recommended ranges for both counts. It is also the only profile that changes how long the bot waits for Zoom's webhook, setting that wait to 1 minute.